**Q: We're migrating networks and swapping a large share of our Claude API IP allowlist at once. I assume removals count toward the per-request change limit, not only additions?**

Yes, both count. The Claude API's beta IP Allowlist returns `ip_allowlist_too_many_changes` with HTTP status 400 when a request adds and removes more ranges than one request can. The remedy is to make the change over several requests.

Three numbers in the error's `details` object help you plan the split:

```
added: number
removed: number
max_changes: number
```

`added` is the number of ranges the request adds, `removed` is the number it removes, and `max_changes` is the most changes one request can make. Because `POST /v1/organizations/ip_allowlist` removes any range a request leaves out, each step must still carry the ranges you are keeping.